**Letting Claude read company mail and shared documents**

An IT administrator at a freight company runs Claude Desktop as a third-party (3P) deployment. Dispatchers keep copying Outlook threads and SharePoint files into Claude by hand to ask about delayed shipments.

The built-in Microsoft 365 connector fits this need. Claude Desktop v1.12603.1 (2026-06-11) added it for third-party deployments. Setup has two parts:

1. The administrator configures the connector from the server presets in the Setup window.
2. Each user signs in through their browser.

After that, Claude can search and read Microsoft 365 mail, calendar, OneDrive and SharePoint, so the dispatchers can ask about a thread or document without pasting it. At release, the connector requested read-only access by default. The Beta label on its presets was removed in v1.14271.0 (2026-06-18).